**Q: My response handler expects one tool call per turn. With `computer_toolset_20260801` I'm seeing several. What shape should I parse?**

Several calls in one turn are normal for this version of the Claude API's computer use tool, and the pattern is called a batch action. Each call is its own `tool_use` block. The `name` field holds the member tool (one of the individual actions in the toolset, such as `left_click` or `screenshot`), and the block carries `"toolset_name": "computer"`:

```json
{
  "type": "tool_use",
  "id": "toolu_01WkoTUvSHDzTBu2xnGk8Ep8",
  "name": "left_click",
  "toolset_name": "computer",
  "input": { "coordinate": [512, 742] }
}
```

Update the handler to run each call in order, return one `tool_result` block for every `tool_use` block, and then call the API again.